**Q: I assumed the Wander.md plugin for Claude was just one connector to the Wander service. Is that all it ships with?**

That is only part of it. The Wander.md plugin in the Claude marketplace includes three components. The first, named Wander, is the one that connects to mcp.wander.md. The other two are wander-notes and wander-onboarding. According to the listing, wander-notes handles work on the notes themselves, such as searching, editing and organizing them, while wander-onboarding gets a person started on Wander. All three appear under "What's included" on the Wander.md marketplace page.